Renee administers a set of servers and keeps their configuration files in a repository. When Claude Code changed a file with a `sed` command, she had to work out from the substitution pattern which lines would be affected. She also writes her instructions in a file and feeds them in from the shell.

Claude Code 2.1.0, released January 7, 2026, improved both parts of her routine. In-place edit commands made with `sed`, the kind that modify a file directly, began to render as file edits with a diff preview, so Renee sees the changed lines themselves. The release also improved reliability for piped input, where one command's output becomes Claude Code's input:

```
cat refactor.md | claude
```

Here the contents of `refactor.md` are piped into Claude Code.